A new hire at a property management firm has been asked to sketch, on a whiteboard, how an autonomous assistant would sort maintenance requests and draft work orders. He wants the smallest set of parts and the order in which to wire them.

Claude Managed Agents (beta) is organized around four concepts. The **agent** holds the model, system prompt, tools, MCP servers and skills. The **environment** configures where sessions run. A **session** is a running agent instance doing one task, and **events** are the messages passed between the application and the agent.

The workflow follows five steps:

1. Create an agent for maintenance triage.
2. Create an environment, with a cloud or self-hosted sandbox.
3. Start a session that references both.
4. Send the requests as events and stream responses over server-sent events (SSE).
5. Steer with more user events, or interrupt, when needed.